**The clickhouse-architecture-advisor skill**

`clickhouse-architecture-advisor` is a skill included in the ClickHouse Best Practices plugin for Claude. Its description opens with "MUST USE" and gives three occasions: designing ClickHouse architectures, selecting between ingestion or modeling patterns, and translating best practices into workload-specific system designs. The description also states that it complements `clickhouse-best-practices`, the skill in the same plugin that is used for reviewing schemas, queries and configurations.